Not every refusal from Claude opens the way to a credit. An application that resends a declined Claude API request has two things to check. First, does this particular refusal have a credit token? That is true only in certain cases. Second, does the new attempt match what a redeeming retry is required to match? These two checks, the presence of the token and the conditions on the retry, govern the Claude Platform feature called fallback credit.